# Habits from other job queues that mislead with `EnvironmentWorker`

Developers who have built queue consumers bring expectations to self-hosted environments in Claude Managed Agents. In these environments a worker on your infrastructure executes the agent's tools, and the SDK class `EnvironmentWorker` wraps polling, dispatch and tool execution. Several familiar habits don't carry over.

**Declaring concurrency on the queue.** The environment's config is `{"type": "self_hosted"}` and nothing more. Pool, capacity and networking settings have no sub-fields there, since you control them on your side.

**Looking for a "pop one job and run it" method.** `EnvironmentWorker` has no `run_one()`. It offers two entry points. `.run()` is the always-on loop that polls and works until cancelled. `.handle_item()` (`.handleItem()` or `.HandleItem()` in other SDK languages) services one work item and never polls.

**Treating the single-item method as a fetch.** The item given to `.handle_item()` must already be claimed, because the method cannot claim anything. Only `.run()` and the mid-level poller claim work items.

**Filtering message types before dispatch.** A guard around `.handle_item()` that screens out non-session work duplicates built-in behavior. The method ignores those items and force-stops them.

**Assuming the environment variable overrides the code.** When `.handle_item()` receives no key, it uses the `environment_key` that the worker was constructed with. `ANTHROPIC_ENVIRONMENT_KEY` is the second choice. Changing the variable has no effect on that lookup while the worker carries its own key.